**SEP-3392's stated security risk for early-stage extensions**

SEP-3392, the Model Context Protocol (MCP) Extension Lifecycle proposal created 2026-09-25, acknowledges a security risk in its own design. Experimental and Beta extensions iterate without Core Maintainer review, needing only Extension Maintainer approval. As a result, an insecure design can be implemented before anyone with security expertise reads it. The proposal answers the risk with controls that include keeping extensions disabled by default at every stage and requiring SEP review for entry to Beta and to Stable.